Claude Desktop is an application that acts as a client for the Model Context Protocol (MCP), which means that it connects to MCP servers. It is available on three operating systems: macOS, Windows, and Linux. Claude Desktop is one MCP client among many. Most MCP clients expose logs and connection state for debugging, and the way Claude Desktop does so is one example of those client developer tools.